**Tunnels page states: absent, redirected or restricted**

The **Tunnels** page in claude.ai **Organization settings** is where Owners reach MCP tunnels. If it's missing, or its link opens another settings page, verify three things: you are an Owner, the organization is on the Enterprise plan, and no compliance configuration rules out tunnels. When all three check out, ask your Anthropic account team for access to MCP tunnels. A page that permits only archiving and revoking is expected after the organization has lost the use of tunnels.